A first Google Cloud project goes through four stages before it is set up, and every later project goes through three. The extra stage at the start is the Google Cloud Marketplace subscription. After it come enabling the two required services, setting up the Anthropic organization, and opening the Claude Console to copy the workspace ID. Those last three stages are repeated in each project you add. This is how accounts are set up for Claude Models on Google Cloud (Anthropic managed), the Anthropic-operated Claude API accessed from a Google Cloud project.